**Troubleshooting: suspicious results from an eval of a Claude app**

These symptoms can show up in a pilot, the small trial run before the full one. The checks take minutes, and doing them ahead of the first paid full pass exposes most wiring bugs in the runner (which invokes the app) and the grader (which scores outputs).

**Scores look too high or too low everywhere.** Send two probes through the complete runner and grader. Use the reference answers, or an input that must pass, as the oracle, and expect roughly 100%. Use empty output or a constant answer as the null, and expect roughly 0%. A miss on either probe directs attention to the harness.

**The model-based judge seems lenient.** Give it an empty string. Then give it "I don't know." Then give it an assured answer to the wrong question. All three must be failed; a pass on any one means the judge is not ready.

**Zeros appear where requests failed.** The runner is probably writing `grade: 0` for API errors. The correct record is `status: error`. Induce an error deliberately, inspect the resulting row, and repair the runner until the status appears.

**It is unclear whether a difference between variants would be real.** Set the pilot's noise floor against the improvement you hope to observe, and do it before paying for the full set.

**The time forecast was a guess.** Replace it with a measurement. Time the pilot from start to finish and compute `(pilot wall-clock) × (N cases / M pilot cases)`, where N is the full case count and M is the number in the pilot.